**Q: So my Claude Code plugin had trouble connecting a little while ago, and now it just says "Skipping connection". Has Claude Code given up on it for good? I'd rather not sit around waiting.**

It hasn't given up. The full message is:

```text
Skipping connection (recent failure cached; retries automatically in 15 min, or edit the plugin config to retry now)
```

Claude Code has cached a recent connection failure, which is why it skips the connection for now. You have two options. You can wait, and Claude Code retries automatically in 15 minutes. If you want another attempt right away, edit the plugin config, which triggers a retry immediately.